Whether a prompt holds a few hundred tokens or more than 200k input tokens, Claude's faster inference option is priced the same way. The charge is a multiplier on the model's standard rates, in force from one end of the context window to the other. For Claude Opus 5.5 that yields $8 USD per million input tokens and $40 USD per million output tokens. This pricing rule belongs to fast mode, enabled with `speed: "fast"`.